Images, SVG, HTML, PDF, JSON and text already render in the claude-api skill's full hill-climbing report viewer, and other files appear as download chips. If an eval of a Claude app needs a display beyond those, the viewer's frontend has to be modified and rebuilt, bearing in mind that extracting the skill does not supply the frontend sources. The rebuild runs through `frontend/scripts/build.sh`. The edit itself is made in `report/frontend/atoms.jsx`, in the component named `ArtifactView`.